Priya maintains a build team's CI and is browsing Anthropic's `oncall-kit` repository on GitHub. She opens a file that reads like a real outage log and wonders whether it records something that happened at a company.

It does not. The file is `test-fixtures/corpus/threads/INC-2003.md`, one of the kit's made-up incident threads, and its heading says so:

```
# INC-2003 — 2026-05-12 (FICTIONAL — test fixture)
```

The invented thread follows one incident to its end. A `ci-flaky-test` alert fires at 08:31. Responder Dan Kovac scopes it by comparing failure rates per pipeline for 6h against yesterday with `sum(ci.test.failures) by (pipeline)`, checks the releases feed and recent merges to `ci/` paths, and reads one full failure log. The root cause is a single test flaking on spot runners from resource contention. He applies a temporary skip with an expiry, routes it to the owner, and resolves at +25m with metrics at baseline.